**Knowing what you want versus surveying the page**

Sometimes the target is already clear, such as an add to cart button on a product page. Other times the whole arrangement of the page must be seen first. Claude's browser use tool, `browser_toolset_20260801`, covers both cases and labels elements the same way in each, with references like `[ref_2]`. For a described target, the description goes into the `query` of `find`, for example `"add to cart button"`. For a survey of structure, the accessibility tree comes back as text from `read_page`.